# Questions and answers: thinking blocks when a Claude conversation changes models

**A conversation moved to a different Claude model. Should the old thinking blocks be removed?**
No. Thinking blocks, the reasoning entries in a response's `content`, should be sent along. The Claude API discards whichever ones the new model can't read and doesn't charge for them. An application that strips them first also gives up a fallback credit.

**Does a block survive a change of platform?**
Its `signature`, the encrypted full thinking, works across platforms. For some models there is an account limit, though: their blocks are usable only in the originating account or a linked account.

**Can anything else tie a block to its origin?**
On models with preserved thinking, yes. There a block is also linked to what came before it, namely the system prompt, the tools and the earlier messages.

**The stored history was built from streams. What protects the signatures?**
Building the final message with the SDK's helper, in whichever language the application uses, leaves every block holding its signature.

**Why do summaries behave differently after the switch?**
With `display` set to `"summarized"`, timing is a property of the model. Some models stream the summary as Claude thinks, and others send it when the reasoning is over. Claude Opus 5.6 and Claude Sonnet 5.6 belong to the second group, and no request setting changes that. Shape can vary too. On Claude Haiku 4.5, Claude Opus 4.5, Claude Sonnet 4.6 and Claude Opus 4.6, the first few lines of a summary go into greater detail than the lines that follow.